An engineer at an online bookstore is moving from the recommendations team to the warehouse team. His manager wants him out of the old project on Claude Platform, while he stays in the company's organization. The old project is a workspace, a division of the organization with its own assigned members.

In the Claude Console, removal works like this:

1. On the Members page (`platform.claude.com/settings/members`), select the recommendations workspace from the **Workspace** dropdown menu.
2. At the end of his row, open the **More actions** menu (three dots) and select **Remove member**.
3. Click **Remove** to confirm.

The first step changes what the action does. If the dropdown shows **All**, **Remove member** removes him from the whole organization instead of from one workspace. The dropdown should show the workspace name before the row menu is opened.